Greeting-card verses are the whole product at one small stationery startup. Its developer has always tuned variety by hand, turning a randomness dial up for birthday jokes and down for sympathy cards, and those settings are baked into every request. Now the team is moving the verse generator to Claude Haiku 5.5, model ID `claude-haiku-5-5`.

The migration should delete those settings. Requests to Claude Haiku 5.5 should omit all three sampling parameters: `temperature`, `top_p` and `top_k`. Removing only `temperature` and leaving the other two in place does not finish the job. The developer should check every code path that builds a request, including shared defaults, and strip the three fields wherever the target model is `claude-haiku-5-5`. One control does remain for this model: the `effort` parameter, which sets how deeply it thinks.